**Signing in to a Claude apps gateway from a machine without a browser display**

A headless remote development box does not block gateway sign-in for Claude Code. Approval happens in the developer's laptop browser, where they open a verification link, while the CLI on the remote machine polls for the result. The device flow keeps those two roles apart. A developer still has to approve the sign-in, which starts with this command run in Claude Code over SSH:

```
/login
```